**Which request differences are harmless to earlier thinking?**

Between turns with Claude Sonnet 5.6, an app lowers `max_tokens`, pretty-prints its JSON, adds a `cache_control` marker, and lists one more `defer_loading: true` tool that nothing has referred to. All of the thinking blocks it sends back remain valid. These edits match the four categories that the Claude API ignores when it compares what precedes each block: other parameters, JSON layout, cache markers, and unreferenced deferred tools. That comparison is the prefix check, which applies to models with preserved thinking and covers `system`, `tools`, and earlier messages.